**Q: I'm containerizing a Python service that calls `AnthropicAWS()` with empty parentheses. Which environment variables does the container need for region and workspace?**

Set `AWS_REGION` and `ANTHROPIC_AWS_WORKSPACE_ID`. The Python client for Claude Platform on AWS (in beta) reads both from the environment, which is why this works without arguments:

```python
from anthropic import AnthropicAWS

client = AnthropicAWS()
```

If the client finds no workspace ID, it fails with an error. It also fails when it needs a region and finds none, since there is no default region. Python tries `AWS_DEFAULT_REGION` after `AWS_REGION`. A region isn't needed when you use an API key together with a base URL in `ANTHROPIC_AWS_BASE_URL`. Credentials are resolved separately, for example from `ANTHROPIC_AWS_API_KEY` or the default AWS credential provider chain.